**`CLAUDE_CODE_ENABLE_TASKS=0`**

Setting the environment variable `CLAUDE_CODE_ENABLE_TASKS=0` makes Claude Code provide the `TodoWrite` tool in place of the four Task tools, `TaskCreate`, `TaskGet`, `TaskUpdate` and `TaskList`. Without that setting, Claude Code provides the four Task tools.

```bash
export CLAUDE_CODE_ENABLE_TASKS=0
```

The choice applies wherever the task-tracking tools are available. In Claude Code v2.1.268 and later, they are on by default only for Claude Opus 4.7, Claude Sonnet 4.6, Claude Haiku 4.5 and earlier models, and other models require opting in.